**Q: Where does `effort` go when I pick a different model for one Claude Managed Agents session? I figured the agent's level would just carry on.**

It goes inside the `model` object of the override, and the agent's level doesn't carry on. A `model` override in `agent_with_overrides` replaces the agent's `model` object in full, including `effort`. Without an `effort` of its own, the session runs at the overriding model's default level. In Python:

```python
session = client.beta.sessions.create(
    agent={
        "type": "agent_with_overrides",
        "id": agent.id,
        "model": {"id": "claude-opus-5-6", "effort": effort_level},
    },
    environment_id=environment_id,
)
```

Set `effort_level` to a level that the chosen model supports, since an unsupported level returns a 400 error. The full replacement also clears the agent's `inference_geo` pin for the session unless you include that field in the object too.